A solutions architect is writing ground rules for a contractor team that will build phone features modeled on Zoom's public example. She needs to state how far the team may trust that code.

The Zoom plugin, a partner-built Claude plugin, gives three pieces of guidance in its phone skill reference on Zoom's CRM-Sample:

- Treat the sample as an architectural reference, not a canonical API contract.
- Apply migration-safe normalizers for call history fields.
- Validate each endpoint payload against the current Zoom Phone API docs.

The plugin's review shows why. It found useful patterns, such as server-only OAuth token handling, but also drift: the sample still mapped responses via the legacy `data.call_logs` shape while migration docs push toward call history/call element shapes. Her rule can be that the team borrows structure from the sample and confirms every payload in the current docs.